**Q: I've just been made the admin for our Cowork setup and I've never built a plugin. Where do I even begin, and do I have to start from nothing?**

Begin in the "Customize" menu, which Anthropic introduced in Cowork on February 24, 2026. It consolidates plugins, skills, and connectors so that admins can see and manage everything in one place. You don't have to start from nothing: a plugin, which turns Claude into a specialized agent for a role or department, can be set up from a starter template or built from scratch. Claude guides the setup by asking questions, so that the skills, commands, and connectors (MCPs) are tailored to your company.